**We're on Claude Team, and another group uses the desktop app through Amazon Bedrock. Can either of us get EDR in Cowork?**

Both were covered as of November 5, 2026. Endpoint detection and response (EDR) in Cowork, which runs your organization's sensor inside the local virtual machine, was in beta on macOS and Windows for Claude Team and Enterprise. The beta also included the Claude desktop app on Amazon Bedrock, Google Cloud Vertex AI, and Microsoft Foundry. Deployment happens through MDM (device management), and it applies only to supported vendors.